**Scenario: a project is tagged halfway through the month**

The Office move project in a Claude Enterprise organization started November with no cost code. On November 16 an administrator gave it a project tag, meaning a label the organization places on a claude.ai project: the tag key was `cost_code` and the value was `CC-4410`. People worked in the project all month, spending $150 USD before the tag was set and $90 USD afterward.

In December the administrator requests a cost report from the Usage and Cost Analytics API, grouped by project and project tag (a beta feature). Such a report has a row for each combination of project and value with usage or cost, so Office move shows up twice, given here by name instead of project ID:

| Project | `cost_code` | Cost (USD) |
| --- | --- | --- |
| Office move | `null` | $150 |
| Office move | `CC-4410` | $90 |

The first row exists because usage is attributed to whatever value its project carried at the moment the usage happened. Adding the tag on the 16th did not reach back to the 1st. The same rule applies if the value is later changed to another code or removed: earlier usage stays where it was counted.

One more row may surprise the administrator. An employee ran several chats outside any project and tagged those chats. They land in the row where both project and value are `null`, since this report reads only a project's own tags. The spend page in claude.ai does include chat and session tags in its totals, and an API report can include them through a separate option.